The TRES Finance tres-asc845-swap-reprice-skill, which reprices swap inflows under ASC 845 so that a clearing account nets to zero, tells Claude to execute `setManualFiatValue` one subtransaction at a time rather than in a batch. `setManualFiatValue` is the GraphQL mutation that writes a new fiat value to a subtransaction. The stated reason for single execution is that errors from locked periods can then be handled gracefully. These calls begin only once the user has confirmed the reprice plan.